**Q: Salesforce connector for Claude: how many tools, and what are they called?**

Five. The Salesforce connector's listing in the Claude marketplace on claude.com names these tools:

- `describe`
- `discover`
- `dispatch`
- `dispatch_readonly`
- `display_widget`

All five names are lowercase and begin with the letter d. Two of them contain an underscore, `dispatch_readonly` and `display_widget`. Note that `dispatch` and `dispatch_readonly` appear as separate tools, so each counts toward the total. The same listing refers to the connector as the Salesforce MCP Server, which it says gives teams access to Customer 360 data and Salesforce capabilities without leaving the chat.